# Decision guide: which credential does a Sign in with Claude app send?

Every app that uses Sign in with Claude (a Beta Service, so parameters can change and it might not suit production) starts with a client ID. You get it by registering the OAuth app and copying the value, shaped like `clid_01ABcDeFgHiJkLmNoPqRsTuV`, from platform.claude.com. What the app sends to `auth.claude.com` beyond that depends on how it is set up.

| Your app | Credential fields |
|---|---|
| Uses a client assertion | `client_assertion_type` and `client_assertion` |
| Has a client secret | `client_secret`, in place of those two fields |
| Is a public client | Neither assertion field, since it has no client assertion |

**If you use a client assertion.** This credential is a short-lived JSON Web Token (JWT) issued by your identity provider. Its `aud` claim has to equal the **Expected audience** on your app's **Client authentication** tab. The JWT goes in `client_assertion`, and `client_assertion_type` is `urn:ietf:params:oauth:client-assertion-type:jwt-bearer`. Point the `CLIENT_ASSERTION_FILE` environment variable at the file that holds the JWT. This Python code reads it:

```python
import os
from pathlib import Path

CLIENT_ID = "clid_01ABcDeFgHiJkLmNoPqRsTuV"
JWT_BEARER = "urn:ietf:params:oauth:client-assertion-type:jwt-bearer"


def client_assertion() -> str:
    return Path(os.environ["CLIENT_ASSERTION_FILE"]).read_text().strip()
```

The read sits inside a function because the file rotates. Calling `client_assertion()` for each request picks up the current JWT.

**If you have a client secret.** Drop both assertion fields and send `client_secret` instead.

**If you are a public client.** Remove the `client_assertion()` function, and leave `client_assertion_type` and `client_assertion` out of your requests.